`inferenceProvider` is the configuration key that selects where Claude Desktop on 3P (the third-party inference setup of Claude Desktop) sends its model requests. Setting it to `anthropic` points the app directly at Anthropic's Claude API instead of a Claude deployment hosted by a cloud provider. With that value, inference traffic goes to Anthropic's API endpoints and does not stay within the organization's cloud provider. The data-residency and compliance statements made for Claude Desktop on 3P do not apply to this option. The administrator also has to choose how users authenticate.